**`skill_read_blocked_undecryptable`**

`skill_read_blocked_undecryptable` is an error listed in the Skills API reference on the Claude platform, and its HTTP status is 409. The reference describes it this way: "A custom skill the request names is stored under an encryption key state the workspace cannot currently decrypt." The error therefore concerns a custom skill named in the request and the workspace's present inability to decrypt it.

```
HTTP status 409
error_code: "skill_read_blocked_undecryptable"
```